**Handing a generated report to an end user**

Suppose a web app asks Claude for a Word report using the `docx` Agent Skill and wants to offer it to the person who requested it. The Claude Messages API response points to the report with an identifier, `file_id`, located within a code-execution tool result block. Spreadsheets, presentations and PDFs made by Skills are identified the same way. Obtaining the real content from that identifier requires the Files API, which the Python SDK exposes on `client.files`.

```python
report = client.files.download(file_id=file_id)
```